Lowering the mental load of security operations, while raising alert quality, improving triage time and proactively identifying suspicious patterns, is what one company believes a multi-agent security monitoring platform can do. Rule writing was among the additional vertical security use cases where it planned to bring in Claude. The company is Panther, and the belief was voiced by its founder, Jack Naglieri, in a customer case study published by Anthropic.